**Two frameworks, one training plan**

A learning manager at a logistics firm is drafting staff training on AI. She has notes on two Claude Academy frameworks and worries that they compete, so she plans to drop one to avoid confusing people.

Claude Academy presents them as two halves of a single system. The 4D Framework is a set of competencies on the human side of working with AI. The Capabilities and Limitations framework covers the machine side, describing four properties of AI. The link between them is explanatory: the properties explain what the 4D competencies are responding to. The manager can therefore keep both and teach them as a pair. When staff practice a 4D competency, she can point them to the four properties to show what in the machine's behavior that competency answers.